# Worked example: from first run to first nightly review

Priya wants the Claude Cookbook's `scheduled_review.py`, a read-only reviewer built on the Python Claude Agent SDK, to check her team's repository every night. Her service directory, `/srv/reviewer`, already holds the script, a virtual environment and `reviewer.env` with the API key.

She starts with a manual run from that directory:

```bash
cd /srv/reviewer && . ./reviewer.env && .venv/bin/python scheduled_review.py /path/to/your/repo
```

It exits 1 with `error_max_budget_usd` and prints no verdict, as is true of every failed run. Scheduling now would repeat this failure nightly, because a cold review that overruns its budget never sets a baseline. She raises `FIRST_RUN_BUDGET_USD` in the script and tries again. The second attempt exits 0 and prints `REVIEW-RUN-COMPLETE: cold`, leaving behind `.last_review_session` and the session transcript that later runs resume.

Still logged in as the same user, since the transcript sits under that user's home, she runs `crontab -e` and adds the 02:00 entry:

```
0 2 * * * cd /srv/reviewer && . ./reviewer.env && flock -n -E 99 .review.lock .venv/bin/python scheduled_review.py /path/to/your/repo >> /srv/reviewer/review.log 2>&1 || echo "REVIEW-RUN-EXIT: $?" >> /srv/reviewer/review.log
```

The `|| echo` tail writes the exit status of a failing invocation into the log. Because findings quote the code under review, she handles `review.log` the same way as the repository.

The next morning the log includes these markers:

```
VERDICT: concerns
REVIEW-RUN-COMPLETE: resumed
```

The cycle closed successfully with exit 0, and the `concerns` verdict still calls for an alert. Priya writes three rules, each anchored at the start of the line: alert on `VERDICT: concerns`, on any `REVIEW-RUN-EXIT` code other than 99 (the code for an overlapping run that was skipped), and on a night with no completion line and no 99 skip to explain it.